The "access grant" message on the Claude API reads in full: `Access to this model requires an access grant your request does not have.` It arrives with a 403 `permission_error` and is rare. It indicates that the request got through the API's access check and was then denied by the model server. As with other 403 errors, it is not retryable, and the general fix is to check the organization's access and workspace settings in the Console.